**Updating an advisor tool request for `claude-fable-5-2`**

Advisor tool requests (the tool is in beta) carry two model IDs: one for the executor, which is the main model, and one in the advisor's `model` setting. A migration edits both together. The executor's change looks like this in Python:

```python
model = "claude-opus-5"  # Before
model = "claude-fable-5-2"  # After
```

In the same edit, set the advisor's `model` to `claude-fable-5-2` or `claude-mythos-5-2`. A Claude Fable 5.2 executor returns a 400 error for any other advisor.